# Approval timeouts in Code tab scheduled runs

The Code tab of Claude Desktop on third-party (3P) applies two timeouts to approval prompts in a scheduled run, which is a saved prompt executing on its schedule. An ordinary prompt left unanswered for about 48 minutes is denied, and the run stops. A prompt for a connector tool that the user set to always need approval is denied after 45 minutes, and in that case the run goes on without that step.